**Q: I always assumed `content_block_stop` meant the block was whole. Since turning on resumption, I got one for a half-written tool call that isn't in the message's `content`. What happened?**

That assumption no longer holds with `resumption` enabled and the `resumption-2026-10-08` beta, where a response can stop in the middle of a block. In the Anthropic Python SDK's `client.beta.messages.stream()`, the `content_block_stop` event for the cut-off block has `event.incomplete` set to `True`. Its `event.content_block` is an `incomplete_*` block, such as `incomplete_tool_use`. The message keeps that block in `incomplete_content`, not in `content`, which is why you didn't find it there.

```python
async for event in stream:
    if event.type == "content_block_stop" and event.incomplete:
        print("cut off:", event.content_block)
```